**Q: What's the "goose" time-savings figure people cite about Claude?**

It comes from a customer testimonial on Anthropic's financial services page. The company said: "75% of our engineers now save 8 to 10+ hours every week using our open source AI agent for creating SQL queries (codename goose)—accelerating velocity and cutting down on busywork." It added: "For the tasks we care about measuring specifically, the Claude family has performed the best." Both statements are the customer's own claims. The performance claim is limited to the tasks that company chose to measure, and it refers to the Claude family as a whole without naming a particular model version.